**Matching a generated skill to the user's warehouse**

When the data-context-extractor skill generates a skill for a user, the SQL notes in it are meant to fit the warehouse that user runs. Ready-made notes exist for five dialect groups: MySQL, Databricks/Spark SQL, PostgreSQL/Redshift, Snowflake and BigQuery. Claude is told to pick the appropriate one and place it in the generated skill. A Snowflake user, for instance, gets the Snowflake notes. These notes live in `references/sql-dialects.md`, a file inside the data-context-extractor skill of the data plugin in Anthropic's knowledge-work-plugins repository on GitHub.